`ChatStore` is the component that holds chats in the Simple Chat App, the Claude Agent SDK demo in the anthropics/claude-agent-sdk-demos repository. It is an in-memory store, so every chat is lost when the server restarts. For production use, `ChatStore` should be replaced with a database so that the app has persistent storage for its chats.